Royalty payouts at an independent record label wait for a slow audit of streaming figures. The label's agent uses async tools on the Claude Messages API, so the audit call first gets a `tool_result` with `status: "running"` and the findings follow later. To keep track, the developer added a `save_audit_result` tool: Claude reads the findings and writes "passed" to a table, which the payout function then consults.

Consulting a table is right, but this one has the wrong author. Records that gate a risky call should be filled by the approver or by the checking system itself. They shouldn't come from anything that Claude sends, nor from text that a tool passes on, since an outsider may have influenced such text. The developer should drop `save_audit_result` and have the audit system write its own row.